**Q: I've always assumed that turning effort down makes an agent noticeably worse. Is it even worth trying on Claude Opus 5?**

It's worth testing, because on one measured workload the pass rate held. On the tau2-bench retail benchmark, run against the Claude API with prompt caching on, Anthropic moved Claude Opus 5 from the default effort to `low`. Cost per task went from $0.142 USD to $0.119 USD, which is 17% cheaper. The held-out pass rate was 77.8% on a three-run confirm, compared with 76.0% at the start. Usage data showed where the saving came from: output tokens fell 34% while the number of calls stayed flat. The change was the first step kept by the Claude API skill's `hillclimb` configuration search.